# Choosing Options for the Code Modernization Pane

The early-access live progress pane of the Code Modernization plugin for Claude Code has six options: `system`, `track`, `panel`, `xray`, `commandPrefix` and `legacyDir`. You set them in `/config`, or under `pluginConfigs` in settings.

**When should the pane appear?** Leave `panel` at its default, `auto`, if you want the pane to open by itself and to draw the one-row show bar while it is hidden. Choose `command` if it should open only when the button or `/modernize-panel` asks for it. Choose `off` to have it neither open nor draw the bar. The command `/modernize-panel [open|close|json]` shows or hides the pane just as the **hide** and **show pane** buttons do, and its `json` form prints the reading behind the display.

**Which system should it follow?** Without a setting, `system` is the first one under `analysis/`, or failing that the first under `legacy/`. To name another, give a name made of letters, digits, `-` and `_`.

**Which way of modernizing should it show?** With `track` at `auto`, the default, the pane follows whichever way the commands are working on the system. Setting `transform`, `uplift` or `reimagine` pins that one.

**Should legacy reads carry analysis context?** `xray` is on by default and attaches that context when Claude reads legacy files.

**How are commands written, and where is the old code?** `commandPrefix` controls how the pane writes the plugin's commands and defaults to `/code-modernization:modernize-`. `legacyDir` names the read-only tree and defaults to `legacy`.

Signing is a command and has no option of its own: `/modernize-sign [name, role]` signs the approval block of the brief.